**Is fast mode pricier on Claude Mythos 5.2 than on Claude Fable 5.2? I figured the restricted-access model would carry a premium.**

On the Claude API they cost the same. Fast mode, requested with `speed: "fast"` in a Messages API request, is priced per million tokens as follows:

| Model | Input | Output |
|---|---|---|
| Claude Fable 5.2 | $16 USD | $80 USD |
| Claude Mythos 5.2 | $16 USD | $80 USD |
| Claude Opus 5.5 | $8 USD | $40 USD |

The gap to plan for is the one from Claude Opus 5.5: moving a fast mode workload from it to either of the other two doubles the input and output rates. These figures are for the Claude API; on Claude Models on Google Cloud (Google managed), Google Cloud sets the prices.